The network dropped halfway through Dmitri's teardown job at a video production company, and he cannot tell whether the request to retire an MCP tunnel went through. He starts sketching a local file that records which tunnels were already handled, so the job never sends the call twice.

That bookkeeping is unnecessary for this call. The Claude Admin API's beta Archive Tunnel endpoint, `POST /v1/organizations/tunnels/{tunnel_id}/archive`, is safe to repeat: against an already-archived tunnel it changes nothing and returns the tunnel. Dmitri can resend the same request and read `archived_at` in the response, which holds the time of archival.

Safe retries do not soften the first successful call, which is irreversible. The endpoint is deprecated as well, superseded by `/v1/tunnels` on the Claude API, and will be removed after a migration window.